**Q: I figured the margin comments in Claude Docs would come after the whole document in tab order. How do I actually get to them by keyboard?**

They come earlier than you expected: the comments beside the text sit right before the text. Press Escape to leave the text, then press Tab repeatedly until you reach them.

After focus lands on one of those comments, Return or Space opens it on a Mac, and Enter or Space opens it on Windows. The Down arrow key moves you to the next comment and the Up arrow key to the previous one. These open and arrow shortcuts apply when focus is on a comment beside the text.